An Enterprise organization that already uses SSO (SAML/OIDC), provisions members through SCIM and enforces tenant restrictions keeps all three as they are when chat and Cowork come together. People continue to enter Claude as organization members, with no second login to set up or remember. These identity settings apply without changes to the new unified Claude experience, which admins turn on as Chat and Cowork unified.